A backend developer, Kwame, is writing code that sends data to Remote and cannot tell which fields his request should contain. He would like to check the shape of the body before sending it.

The Remote.com plugin for Claude has a skill for this, `remote-api-forms`. It builds and validates request bodies for Remote.com's dynamic JSON-Schema form endpoints. A form schema here is a JSON Schema description of the data that an endpoint expects. The skill's own description calls these endpoints "the schema-first mechanism behind most REST writes", which explains why Kwame runs into them when writing data. Fetching a form schema is one of the occasions the skill is meant for, so he can begin there in Claude Code and then build and validate his body against it.